Two illustrators who share a studio compare their bank statements over lunch. Both subscribe to Claude Pro on the web and live in the same town, yet Marta, who has had her plan for a while, is charged in one currency, and Joon, who signed up last week, was offered another. Marta wonders whether her account is set up wrong.

Claude Pro, Max, and Ultra subscriptions can differ in this way. Some subscribers pay in a different currency than the currency, or currencies, that new subscribers in their region would be offered. Marta can move to what Joon was offered by marking her plan to cancel at the end of the current term, waiting for the term to end, and purchasing a new plan. This applies to plans bought on the web; Apple or Google bills subscriptions bought through Claude for iOS or Claude for Android.